# Worked example: one React request with a CLAUDE.md behind it

Priya maintains a web app and uses Claude Code on it. The project has no CLAUDE.md yet, which is the Markdown file in a project's root that Claude Code reads when a session starts. She runs the `/init` command in Claude Code, and Claude generates the file for her. After her edits it has the typical three sections, covering the project, its commands and its code style:

```markdown
# Project

This is a Next.js 15 app using the App Router, Tailwind, and Drizzle ORM.

# Commands
- Dev server: `pnpm dev`
- Run tests: `pnpm test`
- Lint: `pnpm lint`

# Code Style
- Use 2-space indentation
- Prefer named exports
- All API routes go in app/api/
- Use server actions instead of API routes where possible
```

In a new session she types a short request:

```
Create a React component for a product card.
```

Her prompt says nothing about styling, indentation or exports. It does not need to, because Claude Code appends the contents of CLAUDE.md to the prompt. The request and the project description reach Claude together.

Each section supplies something she left unsaid. The `# Project` section names Tailwind, so Claude Code already knows to style the component with Tailwind. The `# Code Style` section supplies the conventions to follow, including 2-space indentation and the preference for named exports. The `# Commands` section records that the dev server starts with `pnpm dev`, tests run with `pnpm test` and linting runs with `pnpm lint`.